**`system` should not hold today's date**

The `system` prompt belongs to the prefix of every thinking block, the preceding content that Claude Platform's prefix check compares on models with preserved thinking, such as Claude Mythos 5.2. Writing the current date into it is a pitfall. Once midnight passes, the date changes, the prefix of the thinking already in the conversation changes with it, and that thinking turns invalid, so the next request can fail. An append-only app leaves `system` as originally written and reports the new date in a message at the end.